**Why the forecast tool trims coordinates**

*I noticed `:.4f` in the forecast URL of the Python MCP weather server tutorial. I'd rather send full GPS precision, so can I drop it?*

Keep it. The National Weather Service API redirects coordinates that have more than 4 decimal places, so the tutorial's `get_forecast` tool rounds them. The tool, written for the Python MCP SDK 2.4.0 or higher, takes `latitude` from -90 to 90 and `longitude` from -180 to 180. Its first request goes to the forecast grid endpoint:

```python
NWS_API_BASE = "https://api.weather.gov"

points_url = f"{NWS_API_BASE}/points/{latitude:.4f},{longitude:.4f}"
points_data = await make_nws_request(points_url)
```

`make_nws_request` is the tutorial's helper that fetches a URL and returns its JSON, or `None` on failure. The points response contains the forecast URL, which the tool requests next.